**The Video SDK Reports tag in the Zoom plugin's REST reference**

The partner-built Zoom plugin in the anthropics/knowledge-work-plugins repository is a Claude plugin for planning, building and debugging Zoom integrations. Its rest-api skill contains `video-sdk-api.md`, an endpoint inventory for the Zoom Video SDK API that mirrors the official Zoom API Hub OpenAPI document for that product area. The inventory sorts 38 operations into four groups called tags: Byos Storage, Cloud Recording, Sessions and Video SDK Reports.

Video SDK Reports is the smallest of these groups, with five operations. All of them use the GET method, and all of them sit under `/videosdk/report/` on the base URL `https://api.zoom.us/v2`. The final path segments are `cloud_recording`, `daily`, `operationlogs`, `telephone` and `webhook_logs`.

Two of the five are described as usage reports. The cloud recording usage report comes from `GET /videosdk/report/cloud_recording`, and the daily usage report comes from `GET /videosdk/report/daily`. Each operation also has an operation ID, the name listed for it beside its method, path and summary. For the cloud recording report that ID is `vsdkReportCloudRecording`, and for the daily report it is `vsdkReportDaily`.

The cloud recording usage report should not be confused with the separate Cloud Recording tag. That tag holds six operations for listing, deleting and recovering recordings, such as `GET /videosdk/recordings`, which lists the recordings of an account. The usage report belongs to Video SDK Reports and has its own path under `/videosdk/report/`.